Twenty minutes after submitting 4,000 greeting-card verse requests to Claude, a stationery brand's developer wants to start collecting the output. Surely most are done by now, but what signals that it's time?

The signal is the `processing_status` field on the Message Batch, the object that the Message Batches API creates for a set of asynchronously processed Messages requests. The field begins as `in_progress`. It changes to `ended` once all the requests in the batch have finished processing, and at that point the results are ready. A batch that still has unfinished requests hasn't reached `ended`.

There are two places to watch the state. A person can open the Console at https://platform.claude.com/workspaces/default/messages/batches. A program can call the retrieval endpoint, `messages/batches/retrieve`, and read the field from the response.